Moving off Claude Opus 5 can lower the price per million tokens from $5 to $4 for input and from $25 to $20 for output, while keeping the 1M-token context and 128K output limit. The knowledge cutoff advances from May 2026 to Oct 2026. The Claude API's default effort changes from `high` to `medium`, and adaptive thinking (model-chosen thinking steered by effort) becomes always on. The model with these traits is Claude Opus 5.6.